**I've always assumed we'd have to consolidate onto one identity provider before managing our Claude organizations from a single console. Is that a requirement of centralized management?**

It isn't. Under Claude's centralized management, available in beta since November 5, 2026, a company can connect more than one identity provider. Single sign-on and directory sync (SCIM) are managed once in the admin console of the parent organization, the entity that represents the company across its Claude Enterprise and Claude Platform organizations. Managing them in one place does not restrict the company to a single provider. The console is at admin.claude.com.